**The pre-presentation check on eval metrics**

The pre-presentation check is a pass over the results of a Claude application's eval that happens before anyone else sees a number. It asks two questions of each metric on each row: is a value there, and could it be a real measurement? Coverage is total, so sampling a few rows or looking only at the headline score falls short. The destination makes no difference either. A figure typed in chat gets the same scrutiny as one written to `metrics.md` or rendered in `report.html`.